**Fewer round trips, at the price of compounding error**

One missed action early in a sequence can spoil every step after it when a computer use agent gets no screenshot in between: later steps assume a screen that never appeared, and the agent may drift off course. Anthropic identifies this compounding error as the downside of a technique whose appeal is efficiency, since N mechanical actions cost one round trip, cutting wall-clock time and output tokens on long-horizon tasks. The technique is the use of batch tools, `computer_batch` and `browser_batch`, which Anthropic treated as experimental on May 13, 2026.